A consultant named Tomas starts a module rewrite in a fresh working folder, and Claude halts, saying it cannot find the code. This is what the `modernize-transform` command in the Code Modernization plugin for Claude Code instructs. The command expects the old code at `legacy/$system`, where `$system` is the system's name. That path is often a symlink to where the code really lives, so Claude is told to say in one line where it points before starting:

```
readlink legacy/$system
```

If `legacy/$system` does not exist, Claude is told to stop and say so, because nothing can run without the code. The fix it gives is:

```
/code-modernization:modernize $system --source <path to the code>
```

Tomas runs that with the real location of his client's code and can then retry the rewrite.